Anthropic's webinar "Building on the Claude Platform: Claude Fable 5 and model orchestration patterns" described the Claude lineup as wider than it had ever been and gave each of four models a role. Fable 5 was the model for frontier reasoning and long-horizon agentic work. Opus 4.8 covered everyday complex tasks, Sonnet 5 was called the workhorse default, and Haiku was for speed and scale.